Handed a Claude API usage report for a sports-news app, a contractor sees one row per model. She suspects that some calls are archive summaries nobody reads immediately and others are live match updates, but the rows blend them together.

She is trying to size batch processing, whose savings ceiling is 50% of the spend on standard-tier traffic that no one is waiting on. A profile grouped by model cannot show that split, so the usage data has to be segmented first:

- Group by `service_tier` to find what already runs as batch.
- Use a finer `time_bucket_width` so that scheduled spikes, such as an archive job firing at a fixed hour, become visible.
- Ask the app's owner which traffic can wait.

The third step is needed because a spike only suggests a scheduled job. The owner knows whether anyone is waiting for its output.